In a Slack channel where a food-truck app's team plans releases, Claude stops helping after a teammate's thread reply is refused by company policy. The app's developer wants the thread working again.

The refusal is a deny verdict from Inference hooks, the Claude Enterprise feature that has the organization's AI security server check governed requests, including those from Claude Tag in Slack. Recovery takes two steps in a fixed order. First, the user edits the denied message, or deletes it if it is a reply, as this one is. Second, the user sends this on its own where Claude was answering, either in that thread or at the channel's top level:

```text
@Claude !restart
```

The new session rereads the messages that are still in Slack. Restarting before the edit or deletion would bring the denied content straight back in.